**`media_stripped`: meaning and fixes**

`media_stripped` tells a Claude API developer that images or documents in earlier turns were dropped, downsized, or swapped for a placeholder, typically by a client-side media cap. Its kind is `blocks_removed` or `blocks_modified`, and it is a preserved thinking diagnosis: replayed `thinking` blocks need the history before them intact. The fixes:

- Downscale media at ingestion.
- Return images inside the `tool_result` of the tool that produced them, so server-side context editing can clear them.
- Use `file_id` only for bytes that would drift.